On-demand compaction, enabled by the `compact-2026-09-04` beta of the Claude API, changes how two compaction patterns interact with preserved thinking. That check, present on models such as Claude Haiku 5.5, invalidates `thinking` blocks when earlier content is edited. With the beta, keep-tail compaction and background compaction (a second request writes the summary while the session continues, then it is swapped in) both become append-only. Without it, neither has an append-only client-side form, and both are Tier 3 breaks that recur across conversations.